**Is there an official worked walkthrough for prompt caching, or do I piece it together from forum posts?** *This is my first week with Claude, and I learn best from examples.*

There is one from Anthropic. The Claude Cookbook includes a prompt caching recipe at https://platform.claude.com/cookbook/misc-prompt-caching, which gives detailed examples and best practices for getting started.

Prompt caching lets the Claude API resume from a specific prefix of your prompt, which cuts processing time and cost when requests repeat the same content. In the Messages API you opt in with `cache_control`, placed either at the top level of the request (automatic caching) or on individual content blocks (explicit breakpoints).